Images from MCP tools are replaced with text on Microsoft Foundry deployments of Claude that are hosted on Azure, meaning inference runs on Azure infrastructure. No error accompanies the replacement. This differs from unsupported features such as code execution and the Files API, which produce a `400 Bad Request` error on those same deployments.